**How long the Java client waits before trying again**

Retries of Claude API requests from the Anthropic Java SDK are spaced out in time. Two things can determine the gap between one attempt and the next. One is a short exponential backoff, a wait that lengthens as attempts add up. The other is a duration given in the response itself, which the SDK honors by waiting that long, and it arrives in the `retry-after` header.